Turning a federation rule on or off for a particular workspace leaves an entry among the compliance activities that the Claude API lists at `GET /v1/compliance/activities`. Disabling the rule for a workspace is logged under the type `platform_federation_rule_workspace_removed`. Enabling it produces an entry that identifies the rule in `federation_rule_id` and the newly enabled workspace in `workspace_id`, and that entry's type is `platform_federation_rule_workspace_added`.